Three volunteers wrote tools for a community theatre's ticketing integration, and each reports failures differently. One message is vague, another is a bare number, and none says what to try next. The coordinator wants them uniform.

Anthropic's Python MCP Server Implementation Guide, a reference file of the mcp-builder skill in the anthropics/skills repository, calls for clear, actionable error messages. It shows a single shared helper that takes an exception and returns a string:

```python
def _handle_api_error(e: Exception) -> str:
    '''Consistent error formatting across all tools.'''
```

Its purpose, stated in that docstring, is consistent error formatting across all tools. Every string it returns begins with "Error:", and several add a next step, such as "Error: Request timed out. Please try again." If all three volunteers hand their exceptions to this one function, the theatre's tools describe failures in the same form.